**An unfamiliar key shows up in the response**

The nightly audit job at a freight-tracking company trusts whatever `GET /v1/compliance/transparency_log/keys` returns. One engineer wonders what the job should do if a key it has never seen appears, and whether older keys can still be looked up.

The job verifies checkpoints, the signed statements of log contents, from the organization's Access Transparency transparency log, a beta feature read through the Compliance API. Appearing in the API response does not make a key trustworthy. The test is Anthropic's published key fingerprints table, kept in its documentation outside the API: any signing key missing from that table is illegitimate, regardless of what the keys endpoint says.

The job should therefore match each key's fingerprint to the table before using it. Old keys remain checkable, because retired keys keep their rows along with their service dates.